**Q: We run a small company on a pile of different software. What can Claude Duet plug into?**

Claude Duet, Anthropic's app where Claude works as a proactive agent for professionals and small business owners, reaches outside tools through the Claude Marketplace. It can use the over 6,000 connectors and plugins offered there. Anthropic names several business tools as examples: Gmail and Slack for messages, Intuit QuickBooks and Stripe for invoices, Gusto for payroll, LinkedIn for job postings, Docusign for agreements, HubSpot for contact and deal history, Canva for social campaigns, and Shopify for an online store. Apps already connected to your Claude account carry over to Claude Duet.